A developer building a Zoom Video SDK app for macOS needs to know which step comes first, which follows, and what happens on leaving a session. That ordering is written down on the macOS Lifecycle Workflow page, which belongs to the video-sdk skill of the Zoom plugin. This Claude plugin, which helps plan, build and debug Zoom integrations, sits among the partner-built plugins in the GitHub repository anthropics/knowledge-work-plugins.